**Q: How do I make one rule stick in Claude Code no matter how many times the conversation gets compacted?**

You have two placements to choose from:

- Put the rule in the project-root `.claude/rules/` directory, without `paths:` frontmatter.
- Move the rule into the project-root CLAUDE.md.

Both work because Claude Code reloads unscoped rules and the project-root CLAUDE.md from disk after compaction, the step that replaces the conversation with a summary. A rule with `paths:` frontmatter, or one in a nested CLAUDE.md, loads into the conversation history on demand, so compaction can summarize it away. If your rule is currently path-scoped, remove the `paths:` frontmatter and make sure the file sits in the project-root `.claude/rules/`.